**Q: My imported project in Claude Desktop has its folder attached, but in Chat, Claude can't see the files. How come?**

That's expected after an import in Claude Desktop connected to Claude for Government. In Chat, Claude can't read a folder that the import put on a project until you add the folder to the project again yourself.

So the fix is to add that same folder to the project once more. For a project that came from a Claude Desktop export zip file, made on another computer, add the folder again and then start a new chat to use the files in Chat.